**Preparing Unicode text for use as a memory's location**

When a name built from user text or non-ASCII characters becomes the location of a memory in a Claude API memory store (beta), check three things. First, the string has to be in Unicode Normalization Form C. Second, its size can't exceed 1,024 bytes. Third, it must be free of control characters, format characters, and the separators U+2028 and U+2029 (line and paragraph). These are requirements on the memory path, the `path` value accepted by endpoints such as Update a Memory.